**How separate nonconformance reports end up in one list**

One run of a nonconformance writeup knows about only the report in front of it, yet a plant needs a view across all of them. Claude for Manufacturing solves this by having each run leave a row behind in a page titled "<Site>: Quality Register". Three moves find that page, in order: check the Open work page's `## Dashboards` line, search with `Artifact` `list` for that exact title, and otherwise make a new one. These instructions are Step 8 of the plugin's `ncr-writeup` skill.